**For consistency I wrote `"exclude_tools": {"type": "tools", "value": [...]}` to match the other options. Right shape?**

That one is different. In a `clear_tool_uses_20250919` edit (tool result clearing, part of Claude API context editing, beta header `context-management-2025-06-27`), three options are objects with a `type` and a `value`: `trigger`, `keep` and `clear_at_least`. The `type` gives the unit, such as `input_tokens` or `tool_uses`. `exclude_tools`, however, is a plain list of tool names with no wrapper object. In Python:

```python
{
    "type": "clear_tool_uses_20250919",
    "trigger": {"type": "input_tokens", "value": 30000},
    "keep": {"type": "tool_uses", "value": 3},
    "clear_at_least": {"type": "input_tokens", "value": 5000},
    "exclude_tools": ["web_search"],
}
```

This edit starts clearing past 30,000 input tokens, keeps 3 tool uses, clears at least 5,000 tokens and spares web search.